"Both-directions coverage" is a check in the eval-audit-and-sweep audit checklist, from Anthropic's "Picking the Right Model" workshop. It says that evals testing a decision or behaviour need both the positive and the negative case. An eval for "does the agent search when it should" also needs "does the agent *not* search when it shouldn't"; otherwise a model that always searches scores perfectly. In the checklist's words, "One-sided evals produce one-sided optimisation." The same check applies to refusals, tool use, escalation and similar two-sided behaviours.